**My daily report is missing, and the run log shows `session_rate_limited_error`. Should I wait a few minutes for it to come through?**

Waiting won't bring it back. When the trigger of a Claude Managed Agents scheduled deployment (beta, header `managed-agents-2026-04-01`) is rate-limited, the attempt is recorded immediately as a failed run with that error type, and it is not retried. The schedule tries again at its next occurrence, which for a daily job means tomorrow. If you need today's report, request a manual run, for example `client.beta.deployments.run(deployment.id)` in the Python SDK.

This error concerns creating the session. Rate limits on API calls made inside a session are a separate matter, and the session handles those itself.